**SMART v1 scopes**

SMART v1 is the legacy scope format of SMART on FHIR, and the fhir-developer skill in Anthropic's Claude for Healthcare plugin notes that it is still widely used. Its form is `<context>/<resource>.<read|write|*>`. Each v1 permission has an equivalent in SMART v2, which uses the letters c (create), r (read), u (update), d (delete) and s (search):

| v1 Scope | Equivalent v2 |
|---|---|
| `patient/Patient.read` | `patient/Patient.rs` |
| `patient/Patient.write` | `patient/Patient.cud` |
| `patient/Patient.*` | `patient/Patient.cruds` |